**I keep pasting the same approver list into five rules of my Claude Approvals policy. Can I define it once?**

Yes. The Claude Approvals policy file, `.claude/approvals.yml`, has a top-level `locals` key for naming values that you want to reuse. A local can hold text, a number, `true` or `false`, a list, or one map. There are two ways to bring it back in: write `"@name"` in the spot where the value belongs, or copy a whole map into a rule with the `use` key.

```yaml
# .claude/approvals.yml
version: 1
locals:
  payments_owner: { count: 1, from: [acme/payments, "!pr/authors"] }
rules:
  - purpose: "The payments API takes two people, one of them a payments owner."
    paths: ["services/payments/api/**"]
    verdict: { claude: comments, seats: [{ count: 2, from: humans }, "@payments_owner"] }
```

Here `"@payments_owner"` fills one item of the rule's `seats` list.